Two veterinarians at the same clinic compare screens while one tries to follow the other's directions for managing what Claude remembers. The menus don't match, and neither can tell whose account is the odd one.

Claude has two memory experiences, new and legacy, and the Settings screen shows which one a user has. The new memory experience shows Settings > Memory, or, in the updated Settings layout, a "Generate memory from chats" setting in Settings > Your Claude. The legacy memory experience shows Memory in Settings > Capabilities, or, in the updated Settings layout, a "Generate memory from chat history" setting.

The two labels in the updated layout are close, so the wording needs a careful read: "chats" signals new, and "chat history" signals legacy. Once each vet knows which applies, she can follow the matching instructions. Only a small number of users still have the legacy experience.